Kwame has a working prototype on his laptop that lets Claude read tickets from his help-desk product. Out of habit, he goes looking for a sandbox version of Claude to try it against.

An MCP server built for Claude is tested against the real Claude client, not a staging environment. Testing the server, which users will see as a connector, covers four activities:

* Adding the server to Claude as a custom connector, which means entering its URL
* Validating auth flows with the MCP Inspector
* Tunneling a local server, which is relevant while the prototype still runs on his laptop
* Preparing a test account for Verified review

Kwame can also connect to the server and debug it from the Claude Code command line, which the Claude Code MCP quickstart explains.